**Q: I'm new to Zoom's Meeting SDK on Electron. What's the overall order of things when my app joins a meeting?**

The partner-built Zoom plugin in Anthropic's knowledge-work-plugins GitHub repository has an Electron Meeting SDK example called Join Meeting Pattern, and it gives five steps:

1. Collect the meeting number, the display name and the passcode/credential strategy.
2. Ensure SDK auth has completed.
3. Call the join/start meeting API via the meeting service.
4. Wait for in-meeting callbacks.
5. Initialize the required controllers (audio/video/chat/share/participants).

The first two steps are preparation, the third is the call itself, and the last two take place after the call has been made.